**Exercises: predict where each file lands in a Claude Managed Agents sandbox**

Claude Managed Agents is a beta feature (header `managed-agents-2026-04-01`). A file uploaded through the Files API reaches the agent when it is listed in the `resources` array at session creation, and the `mount_path` field of each entry chooses its location in the sandbox. Amazon Bedrock sessions receive files without the Files API, so the exercises assume another platform, such as the Claude API. The entries use Python SDK spelling.

```python
resources = [
    {"type": "file", "file_id": "file_abc123", "mount_path": "/data.csv"},
    {"type": "file", "file_id": "file_ghi789", "mount_path": "/src/main.py"},
    {"type": "file", "file_id": "file_def456"},
]
```

1. At what path does the agent read the first file?
2. At what path does it read the second, and who creates `src`?
3. Is the third entry valid, and where does its file appear?
4. A colleague proposes `"mount_path": "tests/unit/test_io.py"`. What should change?

**Answers**

1. It reads `/mnt/session/uploads/data.csv`. The path you supply is rooted under the session's uploads directory, so the sandbox location is `/mnt/session/uploads/` followed by that path.
2. The file sits at `/mnt/session/uploads/src/main.py`. Nested paths work, and the platform creates the `src` directory automatically, with no setup step from the developer or the agent.
3. The entry is valid, because `mount_path` is optional. Without it, the file takes its ID as its name and is placed at `/mnt/session/uploads/<file_id>`. When omitting the field, give the uploaded file a descriptive name so the agent can identify it.
4. The value should be absolute, starting with `/`. Written as `/tests/unit/test_io.py`, it resolves to `/mnt/session/uploads/tests/unit/test_io.py`, and both `tests` and `unit` are created as parent directories.